**Do I have to list every skill by hand in my agent file?**

*I keep adding skill directories and forgetting to wire them up. There's a README in that folder too, if it matters.*

Use a glob. `ant apply`, the `ant` CLI command that builds Claude API resources from files, accepts a wildcard pattern where a path would go. In the frontmatter of `agents/reviewer.md`:

```yaml
skills:
  - ../skills/* # every skill under skills/
```

Each skill the pattern matches (a skill being a directory with `SKILL.md` at its root) is referenced. Matches that aren't skills, your README included, are passed over. An empty result is treated differently: a glob that matches nothing is an error, and so is a plain path that matches nothing.